**Default thinking on Claude 5 and later models, and its cost**

Claude 5 and later models think by default in the Claude API, and thinking is billed as output. Code originally written for a model where thinking is off by default therefore starts paying for thinking when it is moved to one of these models. If costs climb after the switch, reduce effort. To measure the effect, compare this response field before and after:

```text
usage.output_tokens_details.thinking_tokens
```